**The example bank in launch-your-agent**

launch-your-agent is a Claude Code skill, published in the GitHub repository anthropics/launch-your-agent, that helps a technical founder build an agent on Claude Managed Agents (CMA). One of its reference files, `references/examples-bank.md`, is an example bank collected on 2026-06-14. It gathers three kinds of material: official cookbooks, real production deployments, and archetypes, meaning general kinds of agent such as a data analyst.

The bank sets rules about evidence. Everything in §1–§3 must trace to something official from Anthropic: a cookbook, the docs, or a Claude or Anthropic blog. The authors' unvalidated ideas are kept apart in a backlog. Where live sources disagree with the file, the live sources win.

Each kind of material has a job in the skill's interview with the founder. At the opening, Claude is told to offer the two or three closest archetypes as concrete examples of what an agent can be. Later, if the founder's problem resembles a cookbook, Claude is told to lift that cookbook's config shape (tools, resources, event flow) instead of inventing one, and to put the cookbook's link in NEXT-DIRECTIONS.md as further reading. According to the bank, those cookbooks are Python notebooks in the `managed_agents/` folder of anthropics/claude-cookbooks, rendered on platform.claude.com/cookbook.

The production material answers a founder who asks "is anyone actually doing this?" Here the bank points to customer stories in two Claude blog posts, "the evolution of agentic surfaces" and "Claude Managed Agents: get to production 10x faster". Its reading of those stories is that the agent works inside systems the company already uses (codebase, wiki, ticketing, chat) and that the managed harness removes the infrastructure build entirely.